# Version rules to verify: Anthropic SDK tracing in Java and Rust

Java and Rust each attach a specific version number to OpenTelemetry setup for the Anthropic SDK. The two numbers work differently: Java's is a minimum for the Anthropic SDK, and Rust's is a match between a Cargo feature and the OpenTelemetry crates.

## Java: 3.27.0 is a floor

Find `com.anthropic:anthropic-java` in the build file. Add it if it is missing, and update it if the declared version is lower than 3.27.0. In Gradle:

```kotlin
implementation("com.anthropic:anthropic-java:3.27.0")
```

Maven uses groupId `com.anthropic` and artifactId `anthropic-java`. A Java application without the OpenTelemetry SDK adds two more artifacts, `io.opentelemetry:opentelemetry-sdk` and `io.opentelemetry:opentelemetry-exporter-logging`. Both go in at the latest version on Maven Central.

## Rust: 0.33 is a match

Add the crate with its OpenTelemetry feature:

```bash
cargo add anthropic --features opentelemetry-0_33
```

The `0_33` in that name sets the OpenTelemetry version that has to be used. A Rust application that doesn't use the OpenTelemetry SDK yet installs the crates at 0.33:

```bash
cargo add opentelemetry@0.33 opentelemetry_sdk@0.33 opentelemetry-stdout@0.33
```

Watch the punctuation when typing these: `opentelemetry_sdk` has an underscore and `opentelemetry-stdout` has a hyphen.

## After the versions check out

Correct versions cover only the dependencies. The Anthropic SDK emits its spans, the records of traced operations, within your application, and it is the application's OpenTelemetry exporter that sends them to the observability platform. The console exporters installed above print spans, which lets you see them before you connect a platform.